A product manager questions why an automated bug fixer may propose code on its own but needs a human click before disabling a feature. Disabling seems like the smaller act to her. The CLAUDE.md of the Sentry autofix quickstart in anthropics/claude-quickstarts gives the reasoning for its optional LaunchDarkly flag tool. A new Sentry issue starts a Claude Managed Agents session, so anyone who can trigger an error can start one. If the host flipped a flag without approval, an outsider could switch off a feature by sending bad requests. The file states the difference this way: "A pull request has a reviewer in front of it. A flag change does not unless you put one there." The host therefore waits for a person's approval, such as a Slack button or CLI prompt, before calling LaunchDarkly.